Matching the host's theme in an MCP-app widget follows a set order: register a handler for context changes, connect, and then apply the current context one time.

```js
app.onhostcontextchanged = applyHostContext;
await app.connect();
applyHostContext(app.getHostContext());
```

The handler does two jobs. It switches a `dark` class on or off according to whether `ctx?.theme === "dark"`, and if `ctx?.styles?.variables` exists it passes those variables to the ext-apps function `applyHostStyleVariables`. In the `build-mcp-app` skill of Anthropic's mcp-server-dev plugin, where `app` is the widget's `App` instance, this handler is named `applyHostContext`.